**Do I have to tell Claude to use a skill, or does it just happen?**

I'm new to the Code tab in Claude Desktop and keep hearing about skills. Is there a switch I need to flip before Claude uses one?

**Answer:** No switch is needed. Skills extend what Claude can do, and in the Code tab (where Claude Code lives in the Claude Desktop app) Claude loads a skill automatically when it is relevant to your request. When you want a particular one, invoke it yourself in either of two ways. Type `/` in the prompt box, or click the **+** button and select **Slash commands**. Both let you browse what is available, which helps when you don't remember a skill's name.